Windows Subsystem for Linux (WSL) is an unsupported setup for Claude Code's Chrome integration. That integration connects Claude Code to the Claude in Chrome extension so Claude can test web apps, read console logs, fill forms, and extract data from pages. WSL sits on the unsupported list next to API key authentication, `claude setup-token` tokens, and third-party providers like Amazon Bedrock.